**Comparison: Shopify Localization Before and After Reversia Adopted Claude**

Anthropic's case study on Reversia, a translation platform for Shopify merchants, contrasts earlier tools with the version of Reversia built on Claude, which then used Claude Sonnet 4.6 as its primary translation model.

| Area | Earlier tools | Reversia with Claude |
|---|---|---|
| Quality | Co-founder Anatole Rozan called existing Shopify apps' translations "literal and low quality." Reversia's own first version, on a conventional machine translation engine, was also overly literal and produced significant errors on HTML content. | Reversia reported 99% accuracy, consistent across audits of merchant content. |
| Coverage | Metafields and metaobjects, two key content types in a Shopify store, often went untranslated. | Claude handles both, along with SEO title tags, meta descriptions, hreflang attributes and canonical URLs. |
| Links | Internal linking for SEO was broken or ignored. | Internal cross-language linking is handled, and every URL is preserved so that navigation is identical in any language. |
| Language launch | Reversia's first version needed two to three weeks of manual work. | A launch takes minutes. |

Rozan summed up the existing apps as having "massive gaps," adding that most of them capped how many languages a merchant could add.

The old two to three weeks went to coordinating translations, verifying internal links and checking for missed content. With Claude, a merchant activates a language, and products, collections, metafields, URLs, SEO metadata and internal linking are translated automatically, with no manual verification of links or content completeness required. The accuracy figure comes from independent native-speaking translation professionals who reviewed batches of content across multiple language pairs.